Catching the bugs that slip past a quick skim of a pull request, before they reach production, is the job Anthropic set for a feature it announced on March 9, 2026. The feature sends several agents to each pull request to find, verify and rank bugs, and it favors a deep read over a fast one. It is part of Claude Code and is called Code Review.